Labels at a small brewery keep printing with last month's batch number. The agent running the label designer types the new number, moves on, and never notices that the field was locked.

A model operating the computer use tool, Claude Opus 5.5 among them, sometimes acts as if an action succeeded without explicitly checking the result. A prompt that demands a check after every step is the way to prevent it:

```
After each step, take a screenshot and carefully evaluate if you have achieved the right outcome. State in one sentence what the screenshot shows and whether the step succeeded. If it didn't, try again. Only when you confirm a step was executed correctly should you move on to the next one.
```

The instruction asks for a look at the screen, a one-sentence verdict and a retry on failure. For the brewery, the batch field gets inspected before the print step comes up.